# Briefing for a security reviewer: secrets in a Claude Enterprise MCP tunnel

Up to three secrets matter when reviewing the setup of an MCP tunnel: the connect token, the setup token and the key of the certificate authority (CA).

**Who can mint tokens.** An Owner or Primary Owner creates them in claude.ai. The organization needs MCP tunnel access from its Anthropic account team, the Enterprise plan and a supported region. With API key creation turned off, the Owner can't create the tunnel's tokens at all.

**Connect token.** Its reach is the whole tunnel: any tunnel client that connects with it can receive any request for that tunnel. The Owner selects the lifetime under **Expires in** and records the expiry date for tracking. The value is displayed once.

**Setup token.** Its holder can add or revoke a CA on the tunnel. The stack's setup component uses it to register the CA through the beta tunnel certificate API, after creating that CA and the server certificate for the proxy, `mcp-proxy`. The default lifetime is 1 day, the alternative is 7 days, and it too is displayed once.

**CA key.** Its location follows from the certificate option. The options are considered top to bottom, and the first that fits wins:

| Option | CA key in the deployment? |
| --- | --- |
| Your own server certificate | No |
| Your own CA | Yes |
| Setup token | Yes |

A reviewer can ask the team which option it chose, why the earlier ones didn't fit, whether a 7-day setup token was selected, and where the connect token's expiry date is recorded.